An online fishing-tackle marketplace classifies seller listings with message batches on the Claude API. A Go maintenance job copies the batch IDs into a log, and the operator wants a progress line after each group of results, so the code has to know where one group ends and the next begins.

Manual pagination in the Anthropic Go SDK exposes those boundaries. `client.Messages.Batches.List()` fetches a single page, `page.Data` holds that page's items, and `page.GetNextPage()` retrieves the following page. The loop continues while `page` is not `nil`.

```go
page, err := client.Messages.Batches.List(context.TODO(), anthropic.MessageBatchListParams{
	Limit: anthropic.Int(20),
})
for page != nil {
	for _, batch := range page.Data {
		fmt.Println(batch.ID)
	}
	fmt.Println("finished a page")
	page, err = page.GetNextPage()
}
if err != nil {
	panic(err.Error())
}
```

Both calls assign to the same `err`, so it is checked once, when the loop has ended.